Ilya's proxy returns an error whenever a request includes a field called `thinking`. A teammate, Grace, has a different wish: she connects straight to the Anthropic API and wants extended thinking switched off.

Their needs call for different Claude Code variables. For Ilya, `CLAUDE_CODE_DISABLE_THINKING=1` omits the `thinking` parameter from API requests for the main conversation's turns, subagent turns, and the compaction summary. It is a compatibility option for proxies and gateways that reject the parameter.

```bash
export CLAUDE_CODE_DISABLE_THINKING=1
claude
```

Leaving the parameter out doesn't guarantee that thinking stops, since a model that thinks by default may still think. So Grace should use `MAX_THINKING_TOKENS=0`, which explicitly disables extended thinking on the Anthropic API, though there are cases where thinking can't be turned off:

```bash
export MAX_THINKING_TOKENS=0
claude
```